**Q: What transport does Zoom's remote MCP server use, and which clients is it meant for?**

According to `zoom-general`, the cross-product reference skill in the partner-built Zoom plugin for Claude (anthropics/knowledge-work-plugins repository), the Zoom MCP remote server works over Streamable HTTP/SSE. The skill attaches a condition to this path: use it when the target client or agent supports MCP transports. It names Claude and VS Code as examples of such clients. Before designing around the `zoom-mcp` route, which the skill uses for agents that pick tools dynamically, check that your client supports MCP transports.